Owen is writing a gallery view for a Windows app used by a choir that rehearses online. He goes looking for a window per singer so that he can move each tile into a grid, and he finds none.

There are none to find. In Custom UI mode of the Zoom Meeting SDK for Windows, where the app supplies its own meeting window, video elements such as the Active element (which follows the current speaker) and Normal elements (each showing a specific participant) are not separate windows. They are logical render regions within a single D3D (Direct3D) surface, the video container.

To place a tile, Owen calls `SetPos(RECT)` on the element:

```cpp
pActive->SetPos(rect);
```

According to the Zoom plugin's Custom UI architecture page, `SetPos(RECT)` tells the SDK's compositor where to place each video texture within the container. His grid is a set of rectangles on one surface.